A legal-tech freelancer already holds a Python list of partial summaries, one per slice of several related contracts, and needs wording that asks Claude to merge them. The final step of meta-summarization (combining chunk summaries into one overall summary) in the Claude Cookbook guide "Summarization with Claude" (August 7, 2024) shows such a prompt. It inserts every chunk summary with `"".join(chunk_summaries)` and explains what Claude is reading: chunked summaries of multiple related documents from truthful sources, to be combined coherently. The guide's full prompt continues with the sections and format wanted. Its opening and the call to `claude-sonnet-5-5` are:

```python
final_summary_prompt = f"""
You are looking at the chunked summaries of multiple documents that are all related. Combine the following summaries of the document from different truthful sources into a coherent overall summary:
{"".join(chunk_summaries)}
"""
response = client.messages.create(
    model="claude-sonnet-5-5",
    max_tokens=8192,
    system="You are a legal expert that summarizes notes on one document.",
    messages=[{"role": "user", "content": final_summary_prompt}],
)
```